**When a Claude model has no "default effort" listed, does that just mean it picks a level automatically?**

No. A model without a default effort value does not support the effort parameter at all.

"Default effort" is the value that the effort parameter takes by default on the Claude API. Effort steers adaptive thinking, the mode in which the model decides how much to think. Where a default exists, it varies by model: Claude Mythos 5.1 and Claude Fable 5.2 default to `high`, while Claude Opus 5.6, Claude Sonnet 5.6 and Claude Haiku 5.5 default to `medium`. If your code sets effort across several Claude models, check that each one has a default effort value before you rely on the parameter.